The final response is the fourth and last step of tool use, the pattern through which Claude gets outside information from an application. It begins when the application sends the retrieved data back to Claude. Claude then generates a complete response that draws on two inputs: the original question and the fresh data that the server fetched.